**One connection is not enough to watch every agent write**

A single session-level connection gives a Claude Managed Agents (beta) client the coordinator's trace and a condensed view of subagent activity: thread status transitions and cross-thread messages. It never gives the text a subagent is generating, and no query option changes that, because previews are scoped to the thread that produces them. To follow a child live, open its own thread stream and opt in there. Passed on the session stream, the opt-in parameter `event_deltas[]` previews the primary thread alone.